"Can I just accept the defaults?" asks an engineer wiring a furniture-assembly helper on Azure Kubernetes Service (AKS) to the Claude API. She has decoded a sample Microsoft Entra token from a pod, and its `ver` claim reads `2.0`.

One default needs changing. In the Claude Console's **Connect workload** wizard for Workload Identity Federation, the **Microsoft Entra** tile has a **Token issuer** selector, and it starts on v1. That setting exists for tenants whose existing app registrations emit v1.0 tokens. Because her tokens are v2.0, she selects **v2.0 (login.microsoftonline.com)**.

The choice matters because the registered `issuer_url` has to match the token's `iss` claim exactly. A v2.0 token carries `https://login.microsoftonline.com/<TENANT_ID>/v2.0`, while a v1.0 token carries `https://sts.windows.net/<TENANT_ID>/`.